**I get what an action item is, but how does the Enterprise Search digest tell apart decisions, mentions and updates?**

Anthropic's Enterprise Search plugin defines each of these categories in its digest skill, alongside Action Items. Decisions are conclusions reached in threads or emails, approvals or rejections, and policy or direction changes. Mentions are times the user was mentioned or referenced, along with discussions about the user's projects or areas. Updates are status changes on projects the user follows, document updates in the user's domain, and completed items the user was waiting on. The skill has Claude apply these categories to all the activity gathered from connected tools.